`claude_meetings` is a value of `group.product` in the Claude API's beta Get Cost By Dimension report (`GET /v1/organizations/analytics/cost`). It covers work that Claude Meetings runs for the organization rather than for a user account. Part of that work is reported under `claude_code` instead, including work from before the organization's reports began to show `claude_meetings`. Other Claude Meetings usage, such as Claude using a member's connectors in a meeting, counts as that member's own usage and does not appear under `claude_meetings`.